**`sandbox.autoAllowBashIfSandboxed` and `sandbox.allowUnsandboxedCommands`**

Both keys configure the Claude Code sandbox, which isolates Bash commands from the filesystem and network on macOS, Linux and WSL2. `sandbox.autoAllowBashIfSandboxed` runs sandboxed commands without a permission prompt. `sandbox.allowUnsandboxedCommands` either lets Claude retry a blocked command outside the sandbox or forbids that retry. Each can go in any settings file: user, project, local or managed.